At home, an office manager uses Claude on a personal Pro plan and sees a sidebar with Library and Explore. At work, where the company has a Team plan, the layout is the familiar one, and he wonders which admin setting he has missed.

His plan explains the difference. The layout he sees at home is the new look for Claude on the web and Claude Desktop. It is in beta and rolling out gradually on Free, Pro, Max, and Ultra plans, and it isn't available on Team or Enterprise plans, so his work account can't get it.

Because the rollout is gradual, a person on one of the four eligible plans may not have it yet either. If the account menu shows "Try the new look," selecting it turns the layout on. Otherwise there is nothing to turn on.